External Storage and human review for a workspace are both set through `inference_data_privacy`, sent on `POST /v1/organizations/workspaces` or `POST /v1/organizations/workspaces/{workspace_id}` in the Claude Admin API. A Console Admin API key can't send either request with that field, and enabling **Allow API keys to perform sensitive actions** in the Claude Console doesn't change this, because the key belongs to no user or service account. Use an access token with the `org:admin` scope for these requests.